`paired` is where a hillclimb/v2 `Variant` (one compared version in `state.json`) keeps its per-case comparison with the baseline. The outer key is the split, the inner key is the metric id, and each value is a `PairedDelta`. The renderer reads its `.significant` flag to decide on heat-tinting a cell: a within-noise delta leaves the cell neutral. The numbers remain in the field for audit.

```ts
paired?: { [split]: { [metric_id]: PairedDelta } }
```